Once an organization admin has created a Console Admin API key in the Claude Console, a developer can store it in a shell variable and request daily Claude Code metrics with it:

```bash
curl "https://api.anthropic.com/v1/organizations/usage_report/claude_code?starting_at=2025-09-08" \
  -H "anthropic-version: 2026-10-21" \
  -H "x-api-key: $ANTHROPIC_ADMIN_KEY"
```

The key goes in `x-api-key`, next to the `anthropic-version` header, and the date goes in `starting_at`. The path `/v1/organizations/usage_report/claude_code` is served by the Claude Code Analytics API, part of Anthropic's Admin API.